**Q: EFS is for internal use, so surely I apply from our internal organization rather than the one that serves customers?**

It's the reverse. If your company serves customers from a separate organization, apply for Enterprise Frontier Safeguards (EFS, in beta) from that customer-serving organization. Stay out of the Verification Portal, Anthropic's site for applying to programs, from the internal one.

How the internal organization gets EFS depends on the platform. On Claude Platform, you link it after approval, and opening the portal from it before then can block the link. On Claude Platform on AWS or Claude Models on Google Cloud (Anthropic managed), you contact your account team to use EFS in the internal organization instead of opening the portal from it.